Re-explaining a research project, keeping up with new papers and judging a newly released model are three needs that a scientist can each address with something they build. A workspace holds research context for Claude, an agent delivers a weekly report on fresh papers in the field, and a benchmark of five tasks reveals whether the new model does the work better. Learners construct all three in Claude Academy's AI Fluency for Scientists (beta).